# Size, history and integrity of memory stores

A memory store in Claude Managed Agents is a collection of text documents, scoped to a workspace, that outlives any single session. An agent with no store begins each session from nothing. A developer creates a store (ID prefix `memstore_…`) with a `name` and a `description` that the agent sees, then seeds it through `memories.create` with a `path` and `content`.

Three ceilings shape how stores are organized. One memory may be at most 100 kB, about 25k tokens. One store holds at most 10,000 memories, and one session attaches at most 8 stores. The feature inventory in Anthropic's launch-your-agent repository therefore advises many small, focused files spread over several scoped stores, for example a store per user alongside a shared read-only reference store.

Changes leave a trail. Each write produces an immutable memory version, with an ID beginning `memver_`, which can be listed, retrieved or redacted. Versions are retained for 30 days, and recent ones are always kept. No restore endpoint exists, so going back to an earlier state means writing the old `content` again. Where writers might collide, a `content_sha256` precondition gives optimistic concurrency.

Persistence also carries a risk. When a store is attached with `read_write` access and the agent handles untrusted input, a prompt injection can poison the memory, and future sessions then inherit the damage. The inventory's guidance is to use `read_only` access for reference material.

Stores themselves can be retrieved, updated, listed, archived or deleted. Archiving is one-way and leaves the store read-only.